**Is `read_only_hint: true` enough for a read-only Ruby MCP tool?**

*Q: My tool just looks things up. I figured I'd set `read_only_hint: true` and skip the other flags, since unset ones won't get sent anyway. Right?*

A: That assumption doesn't hold for the Ruby MCP SDK. The `mcp` gem sends all four tool annotation hints, which describe a tool's behavior to the host application: `read_only_hint`, `destructive_hint`, `idempotent_hint` and `open_world_hint`. Its defaults mark a tool as destructive and not idempotent, which suits a tool that writes. A read-only tool should set each one explicitly. For a tool that reads from an outside service:

```ruby
annotations(
  read_only_hint: true,
  destructive_hint: false,
  idempotent_hint: true,
  open_world_hint: true
)
```

These remain hints, not guarantees, and a host should rely on them only for servers it trusts.